`org_external_storage_draining` is an activity type in the Compliance API feed returned by `GET /v1/compliance/activities`. External Storage is a storage bucket that an organization owns and registers, and this activity marks the point where it began draining. The trigger is a workspace update or archive that detached the storage and left no workspace using it. After the detach takes effect, the bucket receives no new data, while whatever it already holds stays there until it expires. A separate type, `org_external_storage_updated`, records that an organization updated its External Storage.